Fresh files are appearing under `safeguards-data/slab/` every minute, and the developer of a car dealership group's lead-scoring tool is ready to declare her new workspace live. A colleague points out that the group's service-reminder workspace has been writing to that same bucket for months.

The colleague has spotted the exception. With Enterprise Frontier Safeguards (EFS, in beta on Claude Platform), the usual check is to send non-sensitive test requests, look for new objects under `slab/` or `safeguards-data/slab/` in the bucket chosen under **Sealed Safety Data storage**, and wait 10 minutes after the first one. When another workspace already sends data to the bucket, new objects don't show that this workspace's bucket selection took effect.

She should ask the group's Anthropic account team before sending real traffic, and send only test requests without sensitive data until then.